**What does Anthropic's Claude Code ROI guide measure on spend and tokens?**

On spend, the Claude Code ROI Measurement Guide tracks three cost metrics: total spend, cost per session and cost by model. On tokens, it tracks input/output tokens and cache efficiency, which it groups under token usage. These are two of the four groups of key metrics in the guide, alongside productivity and team analytics. The guide is in the GitHub repository anthropics/claude-code-monitoring-guide and is a walkthrough for measuring the return on investment (ROI) of Claude Code usage.